**Run now: finding the model behind "Default · Set by admin"**

**Run now**, on the detail page of a Claude Code Desktop scheduled task, runs the task immediately. It also offers a way to identify the model when the task's model menu read **Default · Set by admin**, the label Desktop shows when it can't name the model the organization set. After clicking it, open the session for that run; the row beneath the prompt box displays the model's name.